The minimal setup checklist in the Zoom plugin's Setup Guide for the Meeting SDK on Electron lists five numbered steps:

1. Add the Meeting SDK Electron package and native artifacts.
2. Wire preload/main process APIs for SDK invocation.
3. Implement a secure backend endpoint for JWT (JSON Web Token) generation.
4. Add app-level init/auth/join lifecycle handlers.
5. Add structured logging around SDK callbacks and error codes.

This checklist ships with the meeting-sdk skill of the partner-built Zoom plugin in Anthropic's knowledge-work-plugins GitHub repository.